Updates in the Claude Tag API succeed or fail as a whole. If the API rejects a single setting in a request for a Slack channel or a Slack workspace, it stores none of the settings in that request, including the valid ones. The Claude Tag API, which controls whether Claude is on in Slack and how it behaves, is a beta available to Claude Enterprise organizations only.